**Self-check quiz: latency in tool-using Claude API applications**

Use this approximation of a task's wall-clock time to answer:

> task time = calls × time to first token + output tokens ÷ output speed + everything else

Time to first token (TTFT) is the delay between sending a request and the start of the response.

**1. A task drops from six model calls to three, with TTFT unchanged. Which term moves?**
The first one halves, since the call count multiplies TTFT. Reducing calls and shortening TTFT are two of the five ways to cut a task's time. The others are fewer output tokens, faster output and less time outside the model.

**2. A request hits a rate limit and is retried. Where is that delay booked?**
It goes under "everything else", the time spent outside the model. Tool execution, the network, queues, a compaction and the application's own processing belong there too. Trimming any of them shortens the task.

**3. A response opens with a tool call and contains no text. Has visible output arrived?**
Yes. Time to first visible output ends when something usable reaches a person or the application, and that can be either the first text or the start of a tool call.

**4. A teammate's speed-up worked on another project. Can you assume the same lever is available to you?**
No. The available levers differ by platform. On a framework such as the Agent SDK or Managed Agents, many are set by the framework, so first work out which ones your own code controls.

**5. Does the equation prove that the change in question 1 is a win?**
It does not. The equation is first-order: it suggests what to try first, and measurement supplies the verdict.